**Round-0 diagnostic as a budgeting tool for repeats**

The round-0 diagnostic tells an eval-driven Claude cost search where to spend repeat runs in its grid of model tiers (rows) and effort levels (columns).

| Workload profile | Where repeats are budgeted |
|---|---|
| Output-heavy, multi-turn, effort-sensitive | Low-effort cells of the top rows |
| Input-heavy, single-shot, effort-flat | Bottom rows |

Neither result moves the starting point of the staircase walk that searches the grid. That walk begins at the highest cost-plausible new-generation tier at low effort under both profiles.